Invitations can go out to participants when an interview campaign is started, a caution that the Claude marketplace listing for Ontora states directly. Starting is one of several interview tasks that Claude can handle through the Ontora connector. The others are defining what the user wants to learn from employees, creating and editing campaigns, adding participants, following progress, and pausing or resuming. A campaign here means a set of interviews on one shared topic.